**Hot-reloading sessions and mod problems in Claude Code**

A session that hot-reloads a plugin directory is one of two things in Claude Code: an interactive session started with `--plugin-dir`, or a session where hot reloading is on for mods Claude wrote. In such a session, the one-line report about a mod problem, such as a code error that stops the mod from loading or a skipped hook, shows up in the transcript. It is displayed as a dim line that names the mod.